# Troubleshooting `#compact_before_next_turn` (Anthropic Ruby SDK tool runner)

These entries cover the beta tool runner with the `compact-2026-09-04` beta, where `#compact_before_next_turn` schedules a compaction: the conversation's messages are replaced by a summary.

**`ArgumentError` from the call itself.** The method raises it when `context_management` has a `compact_*` edit. Adding such an edit while a compaction is pending raises the same error.

**`ArgumentError` from `#feed_messages` or `runner.params = …`.** Your `#each_message` or `#each_streaming` block is handling the compaction response, which is about to replace the messages. Feeding messages, or assigning params with different `messages`, is refused at that point. Other params remain changeable.

**An edit to the messages array went unnoticed.** In-place edits aren't detected while a compaction is in progress. During a run, change messages through `#feed_messages` or by assigning `runner.params = …`.

**Nothing happened right after the call.** That is expected. The summary is requested only when the current turn is over, including its tool calls, and a `pause_turn` turn is resumed and finished before that.

**A warning appeared and the history is unchanged.** Three causes are possible:

- The API returned no summary.
- The run ended on a turn cut short with tool calls that never ran, such as one with `stop_reason: :max_tokens`.
- With the resumption beta, the run ended on a turn whose last complete block is thinking or a server tool's call or result, and you appended no message to the thread after it.

**The run ended early and never compacted.** Stopping at `max_iterations` or using `break` in the block also skips the pending compaction.